Retired teacher Gordon searched every Claude settings screen for a switch to stop the month-in-review summaries and couldn't find one.

No such switch exists. Claude's monthly recap (Reflect) is available by default for eligible accounts where memory is on, which covers Free, Pro, Max and Ultra plans but not Team or Enterprise. It has no dedicated toggle: while the memory setting is on, the recap is enabled too.

To disable it, Gordon opens **Settings > Your Claude** (or **Settings > Memory** in the older Settings layout) and turns off **Generate memory from chats**. Because that is the memory setting itself, he can't keep it on and have the recap disabled. Turning memory off hides recaps that are already stored without deleting them, and "Delete stored reflections" on the Reflect page removes them.